# Review comments on a proposed Claude Security rollout

The proposal covers Claude Security, the beta capability in Claude.ai for Claude Enterprise accounts that scans repositories for vulnerabilities. A Project is a group of up to eight repositories.

> "Put the search, billing, and mobile teams' repositories into one shared Project."

Please split this. One Project per service or team keeps findings attributable, and reviewers won't have to wade through results that belong to someone else.

> "Give the mobile client and its backend separate Projects."

These two should stay together. When repositories that work together share a Project, Claude can trace issues across them.

> "Add the whole monorepo with no scope."

For large repositories and monorepos, set a folder scope on the repository and exclude folders that don't need coverage. Narrowing the scope increases determinism and focuses Claude's attention.

> "Exclude the shared library folder so that Claude never reads it."

Exclusion doesn't work that way. Claude can still trace logic and pull context from across the broader codebase as needed, and that includes excluded folders.

> "Dismiss noisy findings quickly, without comments."

Ask reviewers to choose a reason and add a triage note each time. A finding can be dismissed as a false positive, an accepted risk, a duplicate, or for another reason, or it can be marked fixed. The reason and note form an audit trail for future reviewers, and Claude reads the notes on dismissed findings and uses them for that Project.

> "How will we know who changed a finding?"

Each finding keeps a History showing who changed it and when.